**The `organizationSettings` query in TRES**

`organizationSettings` is the field under `admin` through which TRES organization settings are read in GraphQL:

```graphql
query {
  admin {
    orgName
    organizationSettings {
      # include only the fields relevant to the user's question
    }
  }
}
```

The organization is resolved from the auth token, so no org ID is needed. The `tres-settings-management` skill in the TRES Finance plugin for Claude Code tells Claude never to request all fields at once and to pick the category relevant to the question.